**Which hello-world-v2 mode shows which Claude Agent SDK V2 feature**

To see session persistence with the Claude Agent SDK V2 Session API, the mode to pick in the hello-world-v2 example (anthropics/claude-agent-sdk-demos) is `resume`. A conversation over several turns is under `multi-turn`, the `unstable_v2_prompt()` call is under `one-shot`, and a basic session is under `basic`. The mode name is appended to `npx tsx v2-examples.ts`, which runs the example's TypeScript script, and `npm install` comes before it.

```bash
npm install
npx tsx v2-examples.ts resume
```